Finding lookalikes with machine learning (ML) similarity matching, surfacing buyer intent and real-world business scoops, and getting contact recommendations ranked by AI are tasks that Claude can carry out by orchestrating ZoomInfo tools. The same toolset covers company and contact search, along with enrichment of either one using verified contact details and firmographics, meaning company-level descriptive data. Claude reaches these tools through the ZoomInfo plugin.